**I'm new to Better Stack dashboards and my charts look a bit rough. Does the Claude plugin have anything for changing colors or fixing the axis?**

Yes, that is the purpose of the chart-styling skill. Within the Better Stack plugin for Claude, chart-styling is a reference for Better Stack chart styling and advanced settings. For color, it covers series colors, the coloring thresholds on number charts, and the color categories on heatmaps. It also covers the order of series, gauge bounds, y-axis tuning and custom units. A separate skill, chart-generation, is the reference for chart types, units and settings when the charts are first being created.